**New to the Claude Agent SDK. I want my agent to use both my personal Claude setup in my home folder and the setup in the repo. What do I pass?**

Name two setting sources, which are the places the SDK loads file-based settings from. `"user"` loads from `~/.claude/`, and `"project"` loads from `./.claude/` in the working directory. Together they give the agent CLAUDE.md, skills, hooks, and permissions from both locations.

Python:

```python
import asyncio
from claude_agent_sdk import query, ClaudeAgentOptions, ResultMessage

async def main():
    async for message in query(
        prompt="Help me refactor the auth module",
        options=ClaudeAgentOptions(
            setting_sources=["user", "project"],
            allowed_tools=["Read", "Edit", "Bash"],
        ),
    ):
        if isinstance(message, ResultMessage) and message.subtype == "success":
            print(message.result)

asyncio.run(main())
```

TypeScript:

```typescript
import { query } from "@anthropic-ai/claude-agent-sdk";

for await (const message of query({
  prompt: "Help me refactor the auth module",
  options: {
    settingSources: ["user", "project"],
    allowedTools: ["Read", "Edit", "Bash"]
  }
})) {
  if (message.type === "result" && message.subtype === "success") {
    console.log(message.result);
  }
}
```